**Q: Which version of the Anthropic C# SDK do I need for `billing_policy`, and is it stable yet?**

Version 13.10.0 (2026-11-17) added the `billing_policy` request parameter, and it did so as beta support, not as a generally available feature. Several related API additions shipped in the same release:

- the `contract_spend_limit_reached` error code on messages
- the `user_profile_billing_not_authorized` error code
- error codes for linked billing refusals
- webhook events for external key failure and for external key recovery

A project on 13.9.0 or earlier predates all of these, so move to 13.10.0 or later before writing C# code that sets the parameter or handles those codes and events.